Beta, as a label on a Claude feature, means that the feature is further along in development than one in research preview, the earlier of Anthropic's two pre-release stages. A beta feature is stable enough for regular use. It is not finished, though: Anthropic keeps refining how it works, guided by what it learns from the people who use it.